# How to preserve knowledge from a legacy codebase with Claude Code

Anthropic's Code Modernization Playbook lists knowledge preservation as one of the returns on modernizing legacy code, and it outlines a process that uses Claude Code, an agentic coding tool. The process has three steps.

1. **Extract institutional knowledge.** The team uses Claude Code to draw this knowledge out of the legacy codebase.
2. **Create understandable documentation.** Claude Code and other agentic coding tools can produce documentation from one command or one text prompt, the playbook says. New developers get from it the context needed to understand the systems and maintain them effectively.
3. **Facilitate migration and Q&A.** Robust test suites support this final step.

The playbook claims that this process "prevents the cycle from repeating," so that codebases, along with the critical systems they power, can easily migrate to more modern architectures.

## What a team can expect from modernization

Specialized knowledge comes up in two other parts of the playbook's argument about returns. On speed, it says that teams freed from legacy constraints see a dramatic acceleration in feature delivery. Multi-month projects shrink to weeks because the technical barriers that used to demand specialized knowledge and careful orchestration are gone.

On money, the playbook names a reduced need for specialized expertise as one of two sources of lower operational expenses, the other being decreased maintenance costs. It regards financial gain as the most significant return that modernization can bring, and it says that teams with lower expenses can put more resources into innovating.